The CorralData connector gives Claude both read and write access to CorralData boards, datasets and widgets. Its Claude marketplace listing names three kinds of work that this covers: running and validating SQL, building and updating dashboards and data apps, and managing filters and schemas. All of it is done through natural language via AskCorral.